A marketing tool lets Claude draft and send newsletters through a function the developer wrote. Her Python loop runs every tool call it finds in a response. She needs a clear rule for when the loop should end, including the case where Claude declines partway through a request.

A manual streaming tool loop on the Claude API first collects the `tool_use` blocks, which are Claude's requests to call a tool. It then exits on any of three conditions:

```python
# inside the while loop, after response = stream.get_final_message()
tool_uses = [b for b in response.content if b.type == "tool_use"]
if response.stop_reason in ("end_turn", "refusal") or not tool_uses:
    break
```

An `"end_turn"` stop or a text-only answer leaves nothing to run. The `"refusal"` case needs the explicit check because a refusal can cut a `tool_use` block off mid-input. The block may still be in `response.content`, and executing it could send a half-written newsletter.